**Q: What's the exact spelling of the "previous message" setting for cache diagnostics in Claude's C# SDK? I keep guessing `PreviousMessageId`.**

The property is `PreviousMessageID`, with both letters of `ID` capitalized, and it sits inside `Diagnostics`:

```csharp
Diagnostics = new() { PreviousMessageID = previousId }
```

In this line, `previousId` is your own variable holding the previous message's id. Cache diagnostics are non-beta in the Claude API C# SDK, so the request goes through `client.Messages.*` and uses the non-beta types from `Anthropic.Models.Messages`. The other two key types for the feature are `CacheControlEphemeral` and `ContentBlockParam`, both without a `Beta` prefix.